A math-homework checker on Claude Opus 4.5 (`claude-opus-4-5-20251101`) is supposed to reason through each problem first. The developer switched reasoning on, calls succeed, and yet no reasoning ever appears in the responses. Each request still ends with an `assistant` message reading `Verdict:`.

That last message is a prefill, text that Claude continues, and it explains the gap. On Claude 4.5 and earlier models, combining a prefill with extended thinking (`thinking.type` set to `enabled`) raises no error. The Claude API simply handles the request as though thinking were off, and the response contains no `thinking` block.

To get extended thinking, the developer removes the prefill, ends `messages` with a `user` message and describes the verdict format in the system prompt. Claude Opus 4.5 is deprecated on Anthropic-operated platforms, and its recommended replacement doesn't accept a prefill.